**"CMake version too old"**

"CMake version too old" is one of the CMake errors listed in the Zoom plugin's build-errors guide for the Zoom Video SDK for Linux. The Zoom plugin is a partner-built Claude plugin in Anthropic's knowledge-work-plugins repository. Its fix installs the latest CMake from Kitware's APT repository by importing the Kitware key, adding the repository, refreshing the package lists and installing `cmake`:

```bash
# Install latest CMake
wget -O - https://apt.kitware.com/keys/kitware-archive-latest.asc | gpg --dearmor - | sudo tee /etc/apt/trusted.gpg.d/kitware.gpg
sudo apt-add-repository 'deb https://apt.kitware.com/ubuntu/ focal main'
sudo apt update
sudo apt install -y cmake
```